Claude Code cloud sessions are not a reliable surface for plugin marketplaces hosted on GitHub Enterprise Server (GHES). A cloud session clones marketplaces inside its session sandbox. The sandbox can reach a GHES instance only when the session's repository is on that same instance, and its git credentials are scoped to the session's repositories. A different host is unreachable, and even a same-instance install can fail. Team and Enterprise organizations using GHES should add the marketplace through the CLI, managed settings or claude.ai instead.